**Q: To save money, could I make a weaker model the advisor for my Claude Managed Agents session?**

A: No. An advisor is a model at least as capable as the agent's own model, so a less capable one doesn't fit the role. Its purpose is strategic guidance: the session's primary thread can consult the advisor mid-turn, while it is still working. You configure it in the agent's multiagent roster with an entry of this type:

```json
{"type": "advisor"}
```

The entry also names the `model` to consult. Advisors were added to Claude Managed Agents sessions on August 7, 2026.